`.claude/plugin-name.local.md` is the pattern for a plugin's user settings file in the plugin-dev toolkit for Claude Code. Phase 5 of `/plugin-dev:create-plugin` has Claude create an example of this file as documentation and place a settings template in the README. Claude also implements the reading of settings in hooks or commands as needed. Finally, it adds this line to .gitignore:

```
.claude/*.local.md
```